The Anthropic SDK for PHP can call the Claude API in a short script. The program below imports `Anthropic\Client` and `Anthropic\Messages\Model`, builds a client from the `ANTHROPIC_API_KEY` environment variable, sends one user message, and dumps the reply. It needs PHP 8.1.0 or later, the `anthropic-ai/sdk` package and a PSR-18 HTTP client such as Guzzle.

```php
<?php

use Anthropic\Client;
use Anthropic\Messages\Model;

$client = new Client(
  apiKey: getenv('ANTHROPIC_API_KEY') ?: 'my-anthropic-api-key'
);

$message = $client->messages->create(
  maxTokens: 1024,
  messages: [['role' => 'user', 'content' => 'Hello, Claude']],
  model: Model::CLAUDE_OPUS_5_6,
);

var_dump($message->content);
```